**Q: I was going to write our escalation steps as percentage increases. That's fine under the FDA Clinical Protocol Template in the anthropics/healthcare clinical-trial-protocol skill, isn't it?**

It isn't. Section 6.1.2, Dosing and Administration, says that, if applicable, the dose escalation scheme and dose regimen should be described "using exact dose, rather than percentages." The template also asks you to state any minimum period required before a participant's dose might be raised to the next higher dose or dose range, and to provide the criteria that will be used to determine dose escalations. For a participant who is responding positively to the intervention, the protocol should specify whether administration would progress to still higher doses.